Matching a whole word by fencing it with `\b` isn't possible in a Claude structured outputs schema. This fragment relies on an unsupported regex feature:

```json
{ "type": "string", "pattern": "\\berror\\b" }
```

Word boundaries, `\b` and `\B`, are one of four gaps in the `pattern` keyword. The others are complex `{n,m}` quantifiers spanning large ranges, assertions that look ahead or behind such as `(?!...)` and `(?=...)`, and backreferences to groups like `\1`. Claude 5.5 and earlier models have some differing rules and limits.